A general counsel once sent directors an approval with a missing attachment and had to send it again. This time he wants a last check before anything leaves his desk.

The `/written-consent` skill, in the corporate-legal plugin of Anthropic's claude-for-legal repository, drafts unanimous written consents and includes review prompts in its output. They list six things to check:

```
BEFORE CIRCULATING — check:
□ Resolution language precisely describes the action (no vague approvals)
□ Correct effective date
□ All required exhibits attached and referenced
□ Authorised signatories named correctly
□ Any director conflicts disclosed or resolved
□ For major actions: outside counsel has reviewed
```

The third line addresses his earlier problem. The first reflects the skill's drafting note that vague resolutions create problems in due diligence. The last applies only to major actions, where the skill doesn't replace outside counsel review. The prompts carry the work-product header.